A home repair marketplace reconciles two copies of each Anthropic case, one fetched over HTTP and one from its cloud bucket. Its script compares timestamps for equality and reports constant mismatches.

The differences are normal. The Safety Cases API (beta, part of the Compliance API on Claude Platform) gives times with fractions of a second, such as `2026-11-23T18:42:07.106255Z`. A Safety Case file, which Anthropic can write to a bucket in the customer's own cloud account, uses whole seconds, and its `created_at` can be slightly earlier.

`updated_at` also follows different rules. In the API it additionally changes when a Safety Notice, a message from Anthropic, names the Safety Case. In the file it changes only when Anthropic writes the file. The script should pair the copies by `id` and stop requiring equal times.